**Questions and answers: where Claude's break reminders and quiet hours live**

*What are these two settings?*
A break reminder nudges you after a set amount of time with Claude in one day. Quiet hours add light friction during windows you've set aside for something else. Both are optional, and you can always continue past them.

*Which plans include them?*
Free, Pro, Max, and Ultra. The controls are in beta on all four.

*Which apps do I use to set them, and where do they take effect?*
You set them in Claude on the web or in Claude Desktop. They then apply in three places: the web, Claude Desktop, and Claude Mobile. A person who mostly uses Claude Mobile sets them on the web or desktop and gets them on the phone as well.

*What is the settings page called?*
It is Settings > Wellbeing, or Settings > Time and focus if you have the older Settings layout. The page used to create a break reminder or quiet hours is also the one for editing and removing them.

*Why is there a link about breaks on my monthly recap?*
In the older Settings layout, the controls also appear on the monthly recap, found at Settings > Reflect, as a link labeled "Set quiet hours and breaks".

*Does that mean they depend on the recap?*
No, they work independently. You can set break reminders and quiet hours without ever opening the recap, and they stay in place if you turn the recap off.